Three emails that the owner was happy with are what Claude should request when it has nothing of the owner's writing to learn from, after stating openly that no sample is available. Guessing is ruled out because an invented voice yields the generic copy the owner wanted to escape, and trust is gained or lost on the first draft. The rule and its reasons are found in the shared `voice-profile.md` of Anthropic's Small Business plugin.